**The Token endpoint field in a Tunnel OAuth configuration**

**Token endpoint** is a field of the Tunnel OAuth configuration that an Owner sets in claude.ai for MCP tunnels in Claude Enterprise. It accepts two kinds of URL: one under `tunnel.anthropic.com`, or one on the same origin as the URL in the **Authorization endpoint** field. Any other URL is rejected, so the fix for a rejection is to enter an address of one of those two kinds.